**Q: `claude import` tells me it could not read the Claude Code config. I've hand-edited `~/.claude.json` quite a bit and I'd hate to lose that work. Is wiping the file my only way out?**

No, you have two ways to fix it. The error appears when Claude Code can't parse `~/.claude.json`, which holds your account details and per-project state.

Since you want to keep your manual edits, open `~/.claude.json` in an editor, correct the JSON syntax, and then run `claude import` again.

If you don't need those edits, start `claude` with no arguments. Claude Code notices the invalid file and offers to reset it. Once that's done, rerun the import:

```bash
claude
claude import
```